Handoffs, finals week and a student's unexpected withdrawal are three moments when a law school clinic can lose a deadline that only one student was remembering. Students juggle several cases, work part-time and are replaced each semester, which makes such losses likely. This is the reasoning given by the `deadlines` skill in the legal-clinic plugin of Anthropic's claude-for-legal repository, which names a missed deadline as the largest operational risk a clinic faces and acts as its central record.